**The short Operations page and the full dashboard**

The short Operations page, made by the morning-plant-pulse skill in the Claude for Manufacturing plugin, is a second page and not a replacement. It is one HTML file per production day, written beside the figures and named `operations-short-<site>-<day>.html`. The Operations Command Center dashboard stays exactly as it is: one per site, updated in place, with its trend panel. The short page's footer reads "The full Operations page is separate; keep both." Nothing on it tells anyone to save over the full page.